**Q: We have several API keys in one workspace. If I create a vault with my key, is it private to that key? And how would I cut off access later?**

It is not private to the key that created it. In Claude Managed Agents (beta), vaults (collections of an end user's third-party credentials) and the credentials inside them are scoped to the workspace. Any API key with access to that workspace can reference them when creating a session, so a teammate's key in the same workspace can start a session using your vault.

To revoke access, delete the vault or delete the credential. Those are the two levels at which you can act: the user's whole collection, or one credential within it.